The elasticsearch-anomaly-detection-explainer skill belongs to the Elastic plugin for Claude. It explains Elasticsearch ML (machine learning) anomaly detection scores, model behavior and how to interpret results. The skill is intended for cases where a user asks why a score is high or low, how the anomaly detection model learns, or what the numbers mean.